When reconciliation leaves a position, trade or cash item unmatched, that break has to be investigated. An AI agent can handle the early work on every one: looking at how similar breaks were resolved in the past, opening a case and writing a draft of the follow-up. This sequence belongs to the reconciliation use case for middle-office operations that Anthropic lays out in "The AI Investment Firm".